**I set `limit=7` to get seven days, as I always have, but the Usage and Cost Analytics API handed me seven mixed rows out of date order. Why?**

`limit` counted time buckets in the legacy Usage and Cost API. In the beta Analytics API it counts rows per page, from 1 to 1,000 with a default of 20.

The shape of `data` changed too. Legacy responses listed time buckets oldest first, empty ones included, each holding a `results` list. Now `data` is a list of rows ranked by `order_by`. Every row has its own `starting_at` and `ending_at`, keeps dimensions in `group`, and keeps metrics in `usage` or `cost`. Combinations without usage or cost get no row, so the page count depends on how many combinations have data.